**Advisor tool and threshold compaction in the Messages API**

The advisor tool (`advisor`) returns the advisor model's output in the Claude API response and stores nothing server-side afterward. Threshold compaction (`context_management`) produces server-side compaction results that are returned and round-tripped statelessly through the API response. On `/v1/messages`, both features are eligible for zero data retention (Legacy ZDR and the beta Enterprise Frontier Safeguards ZDR), and neither is eligible for HIPAA readiness.